**Do I need a guard before touching `->message`?**

*Claude PHP SDK, batch results loop. Can I go straight to `$entry->result->message`, or is some check required?*

Check first. An entry in a Claude message batch does not always succeed: `$entry->result->type` can be `'succeeded'`, `'errored'`, `'canceled'` or `'expired'`. The standard pattern tests `$entry->result->type === 'succeeded'` and reads `$entry->result->message` only inside that branch. The other three types go down a separate path, for example into a list you inspect later.

```php
$notSucceeded = [];
foreach ($client->messages->batches->resultsStream($batch->id) as $entry) {
    if ($entry->result->type === 'succeeded') {
        $message = $entry->result->message;
    } else {
        $notSucceeded[$entry->customID] = $entry->result->type;
    }
}
```

Recording `$entry->customID` next to the type tells you which request each unsuccessful entry came from, since results arrive in any order.